`unset ANTHROPIC_BASE_URL ANTHROPIC_API_KEY ANTHROPIC_AUTH_TOKEN` clears three variables from the terminal used for a Docker Compose restore of self-hosted Claude Managed Agents. If they stay set, Compose passes their values to your server, and the server uses them for model calls.

```bash
unset ANTHROPIC_BASE_URL ANTHROPIC_API_KEY ANTHROPIC_AUTH_TOKEN
```

Run every `docker compose` command of the restore in this same terminal.